Gareth is writing error handling for a deployment tool at a software company on Claude Enterprise. The tool changes which teams get a company-owned Plugin, and so far it logs only the HTTP status, which leaves his teammates with a bare "403" and little else.

The call in question is the Plugins API's Set Plugin Installation Setting, `POST /v1/organizations/plugins/{plugin_id}/installation_settings/{target}`. On top of the general HTTP errors that any method may return, it has one listed error code: `sandbox_egress_restricted`, which comes with HTTP status 403. The code is found in the response body, as the value of `error.details.error_code`.

Gareth updates the tool to parse the body of a failed response and record `error.details.error_code` beside the status. A log line can then show whether a given 403 was `sandbox_egress_restricted`.